**Decision Guide: What to Expect from Dynamic Filtering in Claude's Web Search**

Dynamic filtering is the feature in which Claude writes and executes code to filter web search and web fetch results before they reach the context window. The questions below draw on what Anthropic published on February 17, 2026.

**Do you need to switch it on?** No, provided you use the new web search and web fetch tools with Claude Sonnet 4.6 or Claude Opus 4.6 on the Claude API. It is enabled by default in that setup.

**Are your queries complex?** For tasks such as verifying citations or sifting through technical documentation, Anthropic said to expect gains similar to its benchmark results. It tested both models with and without the feature and with no other tools enabled. Across BrowseComp and DeepsearchQA, performance improved by an average of 11% and input tokens dropped by 24%.

**Must your agent find every answer?** DeepsearchQA is the closer match, because its queries have many correct answers. Its F1 score, a balance of precision and recall, went from 52.6% to 59.4% for Sonnet 4.6 and from 69.8% to 77.3% for Opus 4.6.

**Is cost your concern?** Fewer input tokens did not mean lower cost for both models. Price-weighted tokens decreased for Sonnet 4.6 on both benchmarks, while for Opus 4.6 they increased. Cost varies with the amount of filtering code the model needs to write, so Anthropic advises evaluating the tool on a representative sample of the queries your agent will likely face in production.